The picker template in the `build-mcp-app` skill, part of the `mcp-server-dev` plugin, is a single-select list widget. It expects its tool to return text content holding a JSON object with an `items` array, where each item has an `id`, a `label` and an optional `sub`:

```
{ content: [{ type: "text", text: JSON.stringify({ items: [{ id, label, sub? }] }) }] }
```

Every item is rendered as a clickable list entry showing the label and the `sub` line. Clicking one sends the user message `Selected: ${it.id}`.